`credential_host_in_use` signals an overlap with a read-only credential in a Claude Tag Bundle. The beta Create Bundle Credential endpoint (`POST /v1/organizations/claude_tag/bundles/{bundle_id}/credentials`) returns it with HTTP status 409, in `error.details.error_code`, when the request's `allowed_hosts` covers a host that a read-only credential of the Bundle also covers. A read-only credential has `read_only` set to true: the API cannot update or delete it, and a person changes it in claude.ai.